**Knowing when a requested model is deprecated or replaced**

Someone who asks Claude Code for a particular model may be naming one that is deprecated, or one that gets automatically updated to a newer model. Since version 2.1.183, Claude Code reports either case. Models specified in an agent's frontmatter are included in the check, and runs in print mode (`-p`) receive the message on stderr. The feature is the deprecated or auto-updated model warning that 2.1.183 added.